**When Claude Code doesn't connect to a JetBrains IDE**

A Claude Code session that didn't attach to your JetBrains IDE on its own may have been started in the wrong place, so confirm that `claude` was launched in the IDE's integrated terminal. A session that looks for an IDE and finds none calls for different checks: the plugin must be both installed and enabled, and the IDE should get a complete restart. WSL2 users should also suspect Windows Firewall or NAT networking. This second case appears as "No available IDEs detected" in the output of `/ide`.